**I figured that once Claude's filtering code had processed a fetched page, the API would leave the raw page out of the response. Why is it still there?**

Because keeping it is the default. With dynamic filtering, Claude writes and runs code that processes fetched content, and the web fetch tool's `response_inclusion` parameter starts at `"full"`. Under that setting, the Claude API returns the fetch blocks even when a completed code execution call in the same response has already consumed them.

To get the behavior you expected, use `web_fetch_20260318` or later and set `"response_inclusion": "excluded"`. The nested `server_tool_use` blocks and their matching result blocks then disappear from the response entirely, which suits agentic workflows that never look at raw page content. Results from direct fetches, or from code execution that paused before finishing, still come back in full.